# The life of a setup token during an MCP tunnel CA replacement

When the setup component of a Claude Enterprise MCP tunnel created the certificate authority (CA), replacing that CA requires a setup token. The token passes through three stages.

**Creation.** An Owner, meaning the Owner or Primary Owner role, opens the tunnel's page from **Organization settings > Tunnels** in claude.ai (https://claude.ai/admin-settings/tunnels) and creates the token under **Setup tokens**. The same page shows **Certificates**. The operator brings a terminal with OpenSSL 3, access to each install and, for `helm upgrade`, the recorded chart version and digest or a recovered digest.

**Delivery.** Helm reads the token from the `tunnel-setup` Secret, which is deleted and made again. An empty answer at the prompt creates no Secret, and success prints `secret/tunnel-setup created`.

```bash
kubectl -n mcp-tunnel delete secret tunnel-setup --ignore-not-found
(
  printf 'Setup token: '; read -rs TOKEN; echo
  [ -n "$TOKEN" ] && printf %s "$TOKEN" |
    kubectl -n mcp-tunnel create secret generic tunnel-setup \
      --from-file=setup-token=/dev/stdin
)
```

Docker Compose takes the token when setup runs from the deployment directory. Setup writes its CA and the proxy's server certificate to `data/`, keeps a CA already there, and logs `init completed successfully` last.

```bash
(
  printf 'Setup token: '; read -rs API_TOKEN; echo
  export API_TOKEN
  docker compose run --rm -T -e API_TOKEN setup </dev/null
)
```

**Retirement.** The token is kept until the tool call test of the tunnel passes, and an Owner then revokes it. This cleanup also holds when the old CA was already revoked. In that situation you follow the procedure for what you supplied, deploy a new connect token first if one leaked, and skip revoking the old CA, but an Owner still revokes the setup token and, on Helm, you still delete the `tunnel-setup` Secret.